**Q: I'm new to administering Claude Desktop on 3P. People keep their work all over the place, so the easy option seems to be allowing everyone's whole home folder. Any reason not to?**

Yes, avoid that. `allowedWorkspaceFolders` is the managed-configuration key that lists the folders Claude can use in a third-party (3P) deployment of Claude Desktop, and a home folder should not be on it, because it holds SSH keys and shell start-up files. Each entry includes its subfolders, and Claude can read and write in a listed folder unless its `mode` is `ro`.

List the specific working folders. A path can still start with `~`, which expands per user:

```json
[
  { "path": "~/Projects" },
  { "path": "~/Reports" }
]
```